Entra Workload Identity setup on Azure Kubernetes Service (AKS), which federates a Kubernetes service account with a user-assigned managed identity so that pods can authenticate to the Claude API, has six steps in this order:

1. Enable the OIDC issuer and workload identity on the cluster.
2. Create a user-assigned managed identity.
3. Create a Kubernetes service account annotated with that identity's Client ID.
4. Create a federated credential on the managed identity.
5. Label the pod and set its service account.
6. Decode a sample Microsoft Entra token to see its claims.